Two founders run a podcast-notes service that summarizes episodes with the Messages API. Their only record of token use is a counter they wrote themselves. One founder wants a broad tool for building the product, and the other wants something focused on watching production.

Each preference has a match among the partner platforms for Claude's OpenTelemetry tracing. PostHog is an all-in-one platform for building products. Pydantic Logfire provides production-grade AI and general observability. Both can receive Claude traces, meaning full records of single requests, over the OpenTelemetry Protocol (OTLP).

Whichever they pick, the setup paths are the same. Anthropic SDK tracing means registering a tracer provider in code. API tracing means adding a destination in the Claude Console or with the Admin API, using the Admin permission. Either path reports token usage, and the default Metadata only mode includes token counts.